Tomasz, a network engineer, was given rights to maintain single sign-on for his company's Claude Enterprise organization. After a rebrand he is asked to update the organization name too, and he finds he can't, even though it is on the same page.

That is expected. His custom role has the Identity & Access admin permission, which at View or Manage unlocks only part of the Organization and access page. The unlocked sections are single sign-on (SSO/SAML, group mappings, provisioning), verified domains and domain memberships, the IP allowlist, session settings, restrict organization creation, and organization merger requests.

Other sections there, such as the organization name, default capability settings, and the organization-wide system prompt, still require the Owner role. Tomasz should pass the rename to an Owner, since moving from View to Manage would not unlock it.